**Design note: machine identities in the Claude Admin API**

An internal tool needs to inventory and retire the identities that automated workloads use in an Anthropic organization. The Admin API, which administers the organization, exposes three relevant resources. Federation issuers and rules are part of workload identity federation (WIF), in which the SDK or CLI exchanges a workload's identity token (a JWT) for an access token. A federation rule can target a service account.

**Credential.** The tool authenticates with an `org:admin` OAuth token in `ANTHROPIC_AUTH_TOKEN`. An API key is not an option, because service accounts, federation issuers and federation rules accept only that bearer token.

**Operations.** All three resources share the verbs `create`, `list` and `archive`, so one wrapper shape fits them. In the `ant` CLI:

```bash
ant beta:organization:service-accounts list
ant beta:organization:federation:issuers list
ant beta:organization:federation:rules list
```

Replacing `list` with `create` or `archive` selects the other operations.

**Naming.** The Python SDK (releases from August 26, 2026 on) nests the federation resources, while the REST paths are flat with underscores:

- `client.beta.organization.service_accounts` calls `/v1/organizations/service_accounts`.
- `client.beta.organization.federation.issuers` calls `/v1/organizations/federation_issuers`.
- `client.beta.organization.federation.rules` calls `/v1/organizations/federation_rules`.

**Running in CI.** The tool should not log in interactively there. It relies on a federation rule with `oauth_scope: org:admin` that targets a service account whose `organization_role` is `admin`. A human must create that one rule in the Claude Console.